**Q: Someone on my team mentioned "mods" for Claude Code. Is that just another word for plugins, or something new?**

It was a new capability for plugins. Claude Code 2.1.287, released October 1, 2026, added Claude Mods, which allowed plugins to modify deeper Claude Code behavior. The same release included a built-in mod named "You should know", in which a side agent flags things that you or Claude might miss. That mod is for first-party sessions with telemetry on, and you enable it through the `/plugin` command. To see whether your installation is at 2.1.287 or later, run this:

```
claude --version
```